Faster finishes and cheaper tasks came together in Anthropic's published runs once the model knew it was on the clock, though scores dipped slightly. To try this on the Claude API when wall-clock time is a concern, leave `system` unchanged and add a fresh message after the latest user message reporting how long the work has taken. Models that accept a mid-conversation system message can receive it that way. Because some score is given up, test the effect on the workload before keeping this lever: telling Claude that time matters and showing it the elapsed time.